A developer building a customer-support agent for a bike retailer has sessions running fine. She then tries to plan around two capabilities that a colleague mentioned, and finds that her ordinary setup does not include them.

Both belong to a narrower tier of Claude Managed Agents, Anthropic's managed agent harness. The product as a whole is in beta and needs no application for cloud or self-hosted sandboxes. Inside that beta, MCP tunnels and dreaming are in a more limited research preview. Credentials and the `managed-agents-2026-04-01` beta header get her started with Managed Agents, while enabling these two features takes one more step: she requests access to the research preview through the form at https://claude.com/form/claude-managed-agents. Until they are enabled, she can keep building with the built-in Bash, file, web and MCP server tools.